**Questions and answers about Modern Web Guidance**

*How much ground does the plugin cover?*
Modern Web Guidance, a Claude marketplace plugin that gives coding agents current web platform expertise, covers 102 modern web features and 129 real-world developer use cases. The features sit in three areas, which are CSS & Layout, HTML & DOM, and JavaScript & APIs. The use cases range over accessibility, forms, performance and UI components.

*Can I ask about one particular feature?*
Yes. Ask about a modern feature such as Anchor Positioning, Container Queries, Popover API, View Transitions or scroll-driven animations, and the agent consults the latest standards-based patterns for it.

*Is it tied to one framework?*
No. It works with React, Vue and Angular, among other frameworks. The guidance is framework-agnostic, and the plugin adapts it to your specific setup.

*Does it call outside services?*
The plugin's listing says that it runs entirely offline, with no external API calls.

*Is there telemetry, and can I turn it off?*
The plugin has anonymous telemetry. Setting `DISABLE_TELEMETRY=1` disables it.

*Does the guidance stop at CSS?*
It does not. CSS & Layout is one of three feature areas, alongside HTML & DOM and JavaScript & APIs, and the 129 use cases add task-oriented material on subjects such as forms and accessibility.